**Where briefing instructions for a worker go**

A research worker in a Claude Managed Agents (beta) multiagent session is meant to receive one well-scoped question and return sourced findings. The example "Web researcher" agent on `claude-haiku-5-5` records that usage next to its traits: fast, low-cost and read-only. The text is passed as `description` when the Python SDK's `client.beta.agents.create` creates the worker:

```python
description="Fast, low-cost, read-only researcher. Give it one well-scoped question; it searches, reads, and reports findings with sources."
```

The worker's own working instructions are separate and go in its `system` prompt.